Tracking subagents and agent teams in Claude Code can be automated with hooks, which are handlers the user defines and Claude Code triggers at lifecycle points. The moment just before an agent team teammate goes idle is covered by `TeammateIdle`. The spawning of a subagent triggers `SubagentStart`, and the completion of a subagent's work triggers `SubagentStop`.